A developer of a travel-planning app changes the date in the web search tool's `type` and wonders why searches are now launched by a different route, although no other setting changed. The explanation lies in a default.

On the Claude API, a tool's `allowed_callers` field says where calls may come from. The value `"direct"` means that Claude calls the tool itself. A value such as `"code_execution_20260120"` means that calls come from inside a code execution container. Both kinds can be allowed together.

Defaults depend on the version. The `_20260209` versions of web search and web fetch accept only the code execution caller unless told otherwise. Earlier versions, such as `web_search_20250305`, start from `["direct"]`. To permit both routes, the developer lists both:

```json
{
  "type": "web_search_20260209",
  "name": "web_search",
  "allowed_callers": ["direct", "code_execution_20260120"]
}
```